An open-source maintainer will inherit an add-on that a contributor is building, and he asks what written material will come with the code. If the contributor uses the `vsql-extension-builder` skill from the VillageSQL Skills plugin, which builds extensions for VillageSQL (MySQL with extensions), documentation generation is the final part of the workflow. It includes four items. There is a README and a TESTING guide. There is a record of known limitations, which comes with upstream issue drafts. Last is a structured closing summary. The maintainer can therefore expect an overview, guidance on testing, an account of the extension's limits with drafted issues, and a wrap-up of the work.